A graduate student on a Mac set up desktop alerts for Claude Code and now gets more pop-ups than he wants. He only cares about the moments when Claude asks for permission.

His alert is a `Notification` hook, a shell command that Claude Code runs on that event. Its `matcher` field filters on notification type, so he sets it to `permission_prompt` in `~/.claude/settings.json`. The `osascript` command here is for macOS:

```json
{
  "hooks": {
    "Notification": [
      {
        "matcher": "permission_prompt",
        "hooks": [
          {
            "type": "command",
            "command": "osascript -e 'display notification \"Claude Code needs your attention\" with title \"Claude Code\"'"
          }
        ]
      }
    ]
  }
}
```

The other notification types a matcher can select are `idle_prompt`, `auth_success`, `auth_storage_failure`, `elicitation_dialog`, `elicitation_url_dialog`, `elicitation_complete`, `elicitation_response`, `agent_needs_input`, `agent_completed`, `quota_auto_resume_fired`, `quota_auto_resume_stale`, `quota_auto_resume_disabled` and `plugin_notification`.